A developer at a travel agency is moving an itinerary builder from the Messages API to Managed Agents. In the old TypeScript code, the SDK's tool runner drove the whole back-and-forth with Claude. He now wonders whether his process still has to drive each turn once the work happens in a session.

It does not. With Managed Agents, the session itself runs the agent loop, the repeated cycle of Claude responding, tools running and results going back. The SDK's session tool runner has a narrower role: it runs the developer's tools for the session's custom tool calls, such as his flight-search function. He supplies those tools and leaves the loop to the session.

The session tool runner is in the Python, TypeScript and Go SDKs. Tool runner support for Managed Agents is in beta for all models on the Claude API and Claude Platform on AWS.